**Q: Can a `using` alias save me from spelling out full namespaces when I need both versions of `MessageCreateParams` in Claude C# code?**

It can. The Anthropic C# SDK defines a `MessageCreateParams` in each of two namespaces: the one in `Anthropic.Models.Messages` serves `client.Messages.*`, and the one in `Anthropic.Models.Beta.Messages` serves `client.Beta.Messages.*`. Import the beta namespace normally and alias the non-beta one:

```csharp
using Anthropic.Models.Beta.Messages;
using NonBeta = Anthropic.Models.Messages;
```

From then on, plain `MessageCreateParams` refers to the beta class, and `NonBeta.MessageCreateParams` refers to the non-beta class. Two ordinary imports would trigger compiler error CS0104 (ambiguous reference) on the unprefixed names. Add the alias only where non-beta types are really needed, because importing just the beta namespace is the safest setup.